# Troubleshooting: Claude Code requests return 400 until a model is picked (Claude apps gateway)

**Symptom.** Developers signed in to Claude Code through a Claude apps gateway see requests fail with a `400`. The failures stop after they choose a listed model, for example with `/model`.

**Cause.** The developer's managed policy in `gateway.yaml` has an `availableModels` allow-list that leaves out Claude Code's default model. The gateway enforces that list server-side, and the check covers the model a session starts on.

**Fix.** Add `enforceAvailableModels: true` to the `cli` block that holds the list. What else is needed depends on the entries:

- *The list has an alias such as `sonnet` or a built-in ID such as `claude-sonnet-4-6`.* Sessions now begin on one of those models, and Default in `/model` resolves to it.
- *The list contains `best`.* Change it to `opus`. The gateway doesn't match `best` to a model.
- *The list has neither an alias nor a built-in ID.* Sessions can go on starting on the built-in default, so also set `model` to a listed ID in that policy's `cli` block.

The third case looks like this for a custom ID that the gateway's `models` block defines:

```yaml
managed:
  policies:
    - match: { groups: [restricted-projects] }
      cli:
        availableModels: [restricted-claude-opus-4-8]
        enforceAvailableModels: true
        model: restricted-claude-opus-4-8
        env:
          ANTHROPIC_DEFAULT_OPUS_MODEL: restricted-claude-opus-4-8
```

The `env` entry makes `opus` and Default resolve to the custom ID as well.

**If nothing changes right after the edit.** The edited policy has to be redeployed. Connected Claude Code clients then receive it at their next managed-settings poll, which comes within an hour, apart from changes that take effect only at the next launch. Claude Desktop updates on its own schedule.